**Absolute path for the marketplace, relative path for the plugin**

Before Claude Code accepts a locally stored mod, meaning a plugin that runs code inside Claude Code, as the organization's, it needs two kinds of path and one switch. The marketplace's manifest must point to the plugin relatively, as in `./plugins/acme-guard`, so that it loads in place. Managed settings must identify the marketplace directory absolutely, as in `/opt/acme/claude-plugins`. They must also turn the plugin on. Missing any one leaves the mod counted as a user's. The keys are `extraKnownMarketplaces`, which also registers the marketplace for the user, and `enabledPlugins`:

```json
{
  "extraKnownMarketplaces": {
    "acme-tools": {
      "source": { "source": "directory", "path": "/opt/acme/claude-plugins" }
    }
  },
  "enabledPlugins": { "acme-guard@acme-tools": true }
}
```